**Q: In the Claude Academy DocumentMCP example, what does Claude get back from the reading tool? A snippet, or the whole thing?**

Claude receives the full document content as a string. The tool is named `read_doc_contents` and takes one string parameter, `doc_id`. If that ID is not in `docs`, the server's in-memory dictionary of document IDs and content, the tool raises a `ValueError`. Otherwise it returns `docs[doc_id]`:

```python
@mcp.tool(
    name="read_doc_contents",
    description="Read the contents of a document and return it as a string."
)
def read_document(
    doc_id: str = Field(description="Id of the document to read")
):
    if doc_id not in docs:
        raise ValueError(f"Doc with id {doc_id} not found")

    return docs[doc_id]
```

The code is written for version 1 of the MCP Python SDK (`"mcp[cli]<2"`), where `mcp` is a `FastMCP` server and `Field` comes from `pydantic`.